**Q: Is there anything I can add to Claude for real estate market data? Someone mentioned Yardi.**

Yes. Yardi Matrix is listed as a plugin in the Claude marketplace on claude.com, at claude.com/marketplace/plugins/yardi-matrix. Its one-line description reads "Real estate market intelligence from Yardi Matrix," and the page carries an "Add to Claude" link.

The listing presents the plugin as a way to ask questions about properties, markets and portfolios and get answers from Yardi Matrix. It also names the tools that the plugin provides, among them `search_properties`, `market_analysis` and `find_distressed_assets`. Analysts, investors and asset managers are the intended users, according to the listing.